When a machine or server clock in a plant has really drifted, the plant's IT should hear about it. If the measured gap between two systems' timestamps for one event were overridden to agree with what the user asserts, the only available signal of the problem would be discarded. This reasoning comes from the time-configuration reference, `time-config.md`, that belongs to the `onboarding` skill of the Claude for Manufacturing plugin, and it applies when a user insists that their declared configuration is right.